**Q: Sometimes Claude's tool call is nearly right, but my user wants a parameter tweaked. Do I have to deny it and hope Claude retries with the fix?**

No. In the Claude Agent SDK, the `canUseTool` permission callback (`can_use_tool` in Python) can approve with changes. Modify the tool's input inside the callback, before the tool executes, and return the modified version in the allow result: `updatedInput` in TypeScript or `updated_input` in Python. The tool runs with your version in place of the one Claude requested.

This is useful for sanitizing parameters or paths, adding constraints, or scoping access. For example, after the user approves a `Bash` call, you can copy the input, rewrite `/tmp` in its `command` field to `/tmp/sandbox`, and allow the copy.